A legal research tool hands subtasks to a sub-agent and saves the transcript so work can resume later. The transcript store keeps only user and assistant turns. Instructions that the app had appended partway through the conversation vanish on resume, and the sub-agent's earlier reasoning no longer verifies.

Those mid-conversation `role: "system"` messages are part of the history. Preserved thinking on the Claude API checks that everything before a replayed `thinking` block is unchanged, so dropping several of them is diagnosed as `system_blocks_stripped`. A related mistake is regenerating such a message in place with new text, which is diagnosed as `system_block_rerendered`.

Both have the same remedy: persist the system messages together with the rest of the transcript, and replay them verbatim. A transcript store that does not keep system messages is the first thing to check.